A third-year graduate student has listed everything her project takes for granted, and two items look unlikely to hold. She wants ways to reduce the danger without abandoning the work.

Skill 2 of the scientific-problem-selection skill in Anthropic's Bio-Research plugin, Risk Assessment and Assumption Analysis, addresses this in Phase 5. It treats an assumption scored 4 (10-40% confidence) or 5 (under 10%) on its 1-5 scale as high-risk, and it directs Claude to help develop mitigation for each one. It offers five strategies:

1. Move high-risk tests earlier.
2. Test multiple candidates in parallel.
3. Reframe the question.
4. Change the biological system.
5. Add complementary approaches.

Each strategy comes with a question to ask. For the first, she asks whether a quicker, cruder test could answer most of what she needs. The skill's stated aim is to name, quantify and chip away at risk rather than eliminate it.